Marcus works in portfolio strategy at a pharmaceutical company. He starts from a disease, not a molecule, and wants to see which medicines already treat it, which are still in trials, and whether any carry safety concerns.

The ChEMBL connector in Claude answers this with its `drug_search` tool. The tool finds approved drugs and clinical candidates by therapeutic indication, the condition a drug is meant to treat. It uses MeSH disease terminology, the Medical Subject Headings vocabulary for naming diseases. The drugs come back with their development phase, approval dates, and safety warnings. With ChEMBL connected, Marcus can ask Claude "What are all the approved drugs for treating hypertension? Show their mechanisms of action", which pairs the indication search with the mechanism data that the same connector offers.